**I'm new to Helm. I added a route to values.yaml for my MCP tunnel, so how do I get the cluster to pick it up?**

Run `helm upgrade` with your edited file. For a Claude Platform MCP tunnel (research preview) installed from the Anthropic Helm chart, one command covers everyday edits such as routes, replica count and NetworkPolicy:

```bash
helm upgrade mcp-tunnel \
  oci://us-docker.pkg.dev/anthropic-public-registry/charts/mcp-tunnel \
  --version 2.1.0 \
  -n mcp-tunnel \
  -f values.yaml
```

Include `--version` on every upgrade. It pins the chart, here to 2.1.0, so that a simple route change doesn't fetch a newer chart that you weren't expecting.